# How agents, environments and sessions refer to one another

Claude Managed Agents, a beta feature, splits a run into three objects linked by IDs. An *agent* defines the model, the system prompt and the available tools. An *environment* defines the sandbox in which that agent runs. A *session* is a running instance of an agent within an environment, and it points at one of each.

The links explain the order of a first run. The agent is created, then the environment, then a session that references both. In the fourth step the application opens an event stream, sends a user event and handles events as they come in. The Python SDK code below covers the first three steps on the Claude API:

```python
from anthropic import Anthropic

client = Anthropic()

agent = client.beta.agents.create(
    name="Coding Assistant",
    model="claude-opus-5-6",
    system="You are a helpful coding assistant. Write clean, well-documented code.",
    tools=[{"type": "agent_toolset_20260401"}],
)

environment = client.beta.environments.create(
    name="quickstart-env",
    config={
        "type": "cloud",
        "networking": {"type": "limited", "allow_package_managers": True},
    },
)

session = client.beta.sessions.create(
    agent=agent.id,
    environment_id=environment.id,
    title="Quickstart session",
)
```

Each call returns an identifier. The agent object carries `agent.id` and also `agent.version`, the environment carries `environment.id`, and the session carries `session.id`, which the fourth step uses.

The two reference parameters on `client.beta.sessions.create` are named differently. The agent's ID goes in `agent`, with no suffix, while the environment's ID goes in `environment_id`.

The setting `"type": "cloud"` selects an Anthropic-managed cloud sandbox. The other kind of environment is a self-hosted sandbox, in which tools run on your own infrastructure.